**Checking a channel's connections in Claude Tag**

Claude Tag reports which connections a Slack channel has when a user asks it directly in that channel:

```text
@Claude what can you access from this channel?
```

This check is useful before asking for an output that relies on an outside tool, for example filing a ticket through an issue-tracking connection such as Linear, Jira or Asana. If the answer shows that a needed connection is absent, an admin can add it to the channel.